A coding-bootcamp instructor needs working agent chat apps that students can run and take apart, since isolated snippets leave them unsure how front end and agent connect. The `anthropics/claude-quickstarts` repository on GitHub contains three complete, runnable chat applications for Claude Managed Agents (beta), each paired with a popular chat framework:

| Directory | Framework | Application |
| --- | --- | --- |
| `managed-agents/chat-sdk` | Vercel's Chat SDK | Research analyst |
| `managed-agents/assistant-ui` | assistant-ui | Spreadsheet analyst |
| `managed-agents/copilot-kit-ag-ui` | CopilotKit with AG-UI | Personal finance assistant |

All three share an architecture, which makes them easy to compare in class. The framework renders the chat, while a managed session on the server side runs the agent loop, holds the transcript, runs tools in a sandbox and streams events. The instructor can assign one directory to each student group.